# Support thread: "Where is the PowerPoint Skill in Claude Code?"

**Question from a developer**

Last week I made a slide deck on claude.ai without configuring anything. Today I looked for the same PowerPoint Skill in Claude Code and can't find it. Did I miss an install step?

**Answer**

You didn't. The deck came from one of Anthropic's pre-built Agent Skills, the ready-made packages for PowerPoint, Excel, Word and PDF work. On claude.ai they are active when you create documents, and Claude uses them with no setup.

Claude Code doesn't offer those four. It supports custom Skills, the ones you author, and it bundles the open-source Claude API skill among its built-in commands and Skills. The products that support both pre-built and custom Skills are claude.ai and the Claude API. Skills are also usable with Claude Managed Agents.

**Follow-up from the developer**

I need decks generated from a script, so claude.ai won't do. Must I write and upload a PowerPoint Skill of my own?

**Answer**

No upload is necessary. Call the Claude API's Messages API and reference the pre-built Skill in `container.skills` by its `skill_id`, which is `pptx` for PowerPoint, together with its `type`. The other IDs are `xlsx` for Excel, `docx` for Word and `pdf` for PDF. Include the code execution tool in the request, because it is required and Skills run in its container.

Your options, then:

- One-off decks: claude.ai, with nothing to set up.
- Scripted decks: the Claude API with `pptx` and the code execution tool.
- Claude Code: the pre-built PowerPoint Skill is unavailable there.